`migration/cost-log.tsv` is the file to which every gate in Anthropic's Claude Code Migration Kit now appends. It exists because Run 2 of the kit's test runs (C → Rust, 2026-06-11) showed that cost could not be reconstructed after the fact. The first version was imperfect: in Run 3, which live-tested the Run 2 fixes, the cost-log rows came out malformed. RUN-NOTES.md records that the kit's prompts were then changed to show a literal example row.